A build engineer's orchestration app drives Claude Code through `claude mcp serve`, which runs Claude Code as an MCP server. A slow compile came back before it could have finished, and the result carried a file path she hadn't asked for. The field is `backgroundOutputPath`, and in a Bash or PowerShell result it means the call left its command running in the background. It sits in the result's JSON text and holds the path of the command's output file.

Two things lead to it. The client can set `run_in_background: true` on the call, or a foreground command can move to the background when it reaches its timeout, which is what happened to her compile. Her app should check every Bash or PowerShell result for the field. `backgroundOutputPath` requires Claude Code v2.1.295 or later.